Sending a failed Claude batch request again unchanged is the wrong move when the request itself was invalid; it needs a correction first. Go code detects this case by comparing the error type with `"invalid_request_error"` and can log the accompanying message. With the Anthropic Go SDK and the Message Batches API, both values come from an `anthropic.MessageBatchErroredResult` named `r`, as `r.Error.Error.Type` and `r.Error.Error.Message`.

```go
if r, ok := result.Result.AsAny().(anthropic.MessageBatchErroredResult); ok {
    if r.Error.Error.Type == "invalid_request_error" {
        fmt.Printf("fix %s before resubmitting: %s\n", result.CustomID, r.Error.Error.Message)
    }
}
```